`peak-list` and `cell-diameter-distribution` are two Allotrope Simple Model (ASM) fields for processed data, meaning results of processing algorithms applied to raw data. In the field classification guide of the Bio-Research plugin's instrument-data-to-allotrope skill, `peak-list` holds integrated peak results and `cell-diameter-distribution` holds the histogram data of a cell size distribution. The guide names no dedicated field for two other types: baseline-corrected data, such as corrected spectra, and fitted curves, such as a standard curve fit, go in the `processed-data-document`.